**MCP resource template where the variable ends up as a file path. Anything to check before opening the file?**

Two things, according to the Node/TypeScript SDK v2 guide in the mcp-builder skill from the anthropics/skills repository. A resource template is a URI pattern with variables, such as `example://users/{userId}`, and the values matched from the requested URI are passed to your handler. If one of those variables becomes a filesystem path, the guide says to resolve it with `realpath` and then reject anything that falls outside your server's root directory. Do both before reading the file.